Why would the Claude API turn down a `tool_result` block with `status: "running"` when the model is known to support answering slow tool calls now and sending results later? The obstacle may lie outside the model's support. The particular call might be one that can't be async, or HIPAA readiness might be enabled for the organization, and these two are examples, not a complete list. Either can apply while `async_tools.supported`, the async tools flag in the Models API's `capabilities` object, reads `true` for that model.